**How to assess a lifecycle and try a new process: three exercises from an Anthropic webinar**

Anthropic's on-demand webinar "From Claude Code to an AI-native SDLC" is a session about enterprise engineering organizations and their software development lifecycle (SDLC). Three of the things it teaches are exercises that each work on a specific unit: a stage, a change or a feature.

**Rate the stages one at a time.** The webinar teaches how to give each stage of the lifecycle its own rating. An organization doing this does not chase a single maturity score, which is one figure standing for the whole lifecycle. The unit of this exercise is the stage.

**Follow one change all the way through.** To find the real bottleneck, the webinar has an organization map a single change, starting at the idea and ending in production. The unit here is one change, traced over its full route.

**Put one real feature through the new process.** The session also covers how to run a real feature through the AI-native process in a hands-on workshop. This time the unit is one feature, and it is a real one.

The first two exercises examine the lifecycle, one by rating its stages and the other by locating its bottleneck. The third uses the new process on actual work. Louis Claxton and Reshmi Krishna, both of Anthropic, are the featured speakers.